**Rewriting one clause in Word while the rest stays formatted**

To rework a single passage without disturbing nearby numbering, styles, or formatting, select it and give an instruction such as "Rewrite this clause to make the indemnification mutual" or "Simplify this section for a non-technical audience." The replacement wording picks up the font, paragraph style, and numbering of its surroundings, and text outside the selection is not edited. This is the selected-text editing feature of Claude for Word, the Claude add-in for Microsoft Word on Pro, Max, Team, and Enterprise plans.